A graduate student runs lengthy literature searches with an agent that must condense its earlier work to keep going. She wonders whether allowing more of this condensing helps, and whether the choice of model matters.

The technique is compaction, which lets Claude summarize its past context in order to maintain continuity on long-horizon tasks. Anthropic's April 2026 agent harness article said that over several releases Claude had gotten better at choosing what to remember, and it supported this with results on BrowseComp, an agentic search task:

- Sonnet 4.5 stayed flat at 43% regardless of the compaction budget it was given.
- Opus 4.5 scaled to 68% with the same setup.
- Opus 4.6 reached 84% with the same setup.

In Anthropic's test, then, a larger budget did nothing for Sonnet 4.5, while the two Opus models went well beyond its score.